**Q: What does the code-migration skill in Anthropic's Claude Code Migration Kit actually walk you through?**

The code-migration skill, defined in `skill/SKILL.md` in Anthropic's GitHub repository `anthropics/code-migration-kit-with-claude-code`, has Claude orchestrate a large-scale language migration in six steps:

1. Create the map and the rules.
2. Stress-test the rules.
3. Translate everything.
4. Compile.
5. Run it.
6. Match behavior.

The first two steps produce and test the rules before any bulk translation starts, and the last three check the translated code by building it, running it and matching its behavior. The repository describes itself as reference code that accompanies a blog post and is not actively maintained.